The cloud admin for a restaurant ordering app is asked to run the setup that links the company's Google Cloud project to its Anthropic organization, so that approved programs can apply to Claude use there. Before running it, she asks what Anthropic will be able to do in the project and whether that is permanent.

The relevant step in linking a cloud account is granting verification access. It gives Anthropic read access, and that access differs by cloud. A colleague's notes from linking an AWS account or an Azure subscription therefore won't describe the Google Cloud grant, and she should review the one for her own cloud. The organization can remove the access later. Unlinking the account is a different matter, since only Anthropic can do that.